Three Linux hosts run the tunnel stack for a hotel group's housekeeping MCP server, and the engineer checked only the first one, saw `200`, and wrote "verified" in the ticket. A reviewer sends it back.

When an MCP tunnel in Claude Enterprise spans several clusters or hosts, one good log isn't enough. The engineer reads the log of `mcp-proxy`, the stack's proxy, on every one of them. On each Docker Compose host, within 2 minutes of a call:

```bash
docker compose logs --since 2m mcp-proxy | grep "request completed"
```

A staff member keeps asking Claude to use a housekeeping tool until each of the three hosts has shown a new `request completed` line. One exception applies: if the procedure being followed names a particular install to test, the engineer checks that install rather than all of them.